To reach an Attentive account from inside Claude or another AI assistant, a marketer uses the Attentive MCP server, which provides that connection. It appears in the Claude marketplace as the plugin named Attentive. The tagline on the listing, "Attentive, inside the AI tools you already use.", matches this role, since the connection is described as covering other AI assistants as well as Claude.